**No `workspaces.delete`?**

*I've used plenty of admin APIs and expected plain CRUD for Anthropic workspaces. Create and update are there in the Python SDK, but what do I call when a workspace is finished? And does the CLI match the SDK?*

The method for retiring a workspace is `archive`. The Claude Admin API serves workspaces at `/v1/organizations/workspaces`, and `client.beta.organization.workspaces` has five methods: `create`, `retrieve`, `list`, `update` and `archive`. They are in SDK releases from August 26, 2026 on.

The `ant` CLI matches on four of them: `ant beta:organization:workspaces create`, `list`, `update` and `archive`. To fetch a single workspace, use `retrieve` in the SDK. When listing workspaces in the CLI, `--limit` caps the results instead of setting a page size as it does on most `ant` list commands.